# Questions and answers on outcomes and revisions in the employment-legal investigation memo

These answers describe the memo produced under the internal-investigation skill of the employment-legal plugin in Anthropic's claude-for-legal GitHub repository.

**Where does the memo state its findings?**
They appear in two places. The Conclusions table lists every issue with a finding and a one-sentence basis. The Executive Summary repeats the key findings as bullets, next to a plain-terms account of the allegation, a summary of scope and methodology, and the recommended actions.

**What findings are possible, and by what standard?**
An issue is Sustained, Not Sustained or Inconclusive. The memo states that findings rest on a preponderance of the evidence standard.

**When is the Executive Summary drafted?**
It is written last and placed first, and its length is 2-3 paragraphs.

**How are recommendations arranged?**
The template sorts them into five action types: disciplinary action, policy or process changes, training, further investigation of unresolved threads, and monitoring. For discipline, it says to "state the basis, not just the outcome."

**Where is the draft saved?**
The skill writes it to `~/.claude/plugins/config/claude-for-legal/employment-legal/investigation-[slug]/memo.md`.

**Does an update replace earlier work?**
Claude is told to preserve prior drafting when it revises an existing memo. Before applying changes, it asks the attorney whether to update the full memo or just the affected sections.

**How can a reviewer see what changed?**
Revised sections are marked `[UPDATED: date]`, and the mark stays until the attorney reviews them. The plugin treats every output as a draft for attorney review rather than a legal conclusion.